# Decision guide: shares of a total and KPI displays

These questions apply the chart advice of the `data-visualization` skill, part of the Data Analyst plugin in Anthropic's knowledge-work-plugins repository, to compositions and to KPIs (key performance indicators).

**Are you showing how parts make up a whole?**
Start with a stacked bar chart. A treemap is the alternative when the data is hierarchical, and a waffle chart is the other listed option.

**Does the composition change over time?**
Choose a stacked area chart. When the proportions are the focus, switch to a 100% stacked bar.

**Does the stack hold many categories?**
Drop the stacked bar, because its middle segments become hard to compare. The skill's replacements are grouped bars or small multiples, meaning a grid of small charts with one panel per category.

**Is a pie chart tempting?**
The skill says to avoid it and use bar charts, since humans are bad at comparing angles. An exception requires two conditions together: fewer than 6 categories, and exact proportions mattering less than a rough comparison.

**Would a donut chart solve that?**
Only slightly. The skill rates donuts a little better than pies but with the same fundamental issues, and limits them to displaying a single KPI at most.

**Are you comparing performance with a target?**
Use a bullet chart. A gauge is acceptable as an alternative for a single KPI only.

**Do several KPIs need to appear at once?**
Small multiples are the first choice, and a dashboard with separate charts is the alternative.